# Decision Guide: Where a Lightweight CRM Lives, and When to Leave It

The crm-autopilot skill in Anthropic's Small Business plugin (repository anthropics/knowledge-work-plugins) does not send owners without a CRM (customer relationship management system) off to buy HubSpot. It counts such owners as a large share of the segment and has Claude build them a "lightweight CRM" in a spreadsheet or Notion, maintained exactly the same way. Two decisions follow.

## Decision 1: choosing a home

| Owner's situation | Home | The skill's reasoning |
|---|---|---|
| Default case | Google Sheets or Excel | Every owner can open it, share it and take it with them |
| Already uses Notion | Notion | Better for notes, worse for anything numeric |
| Already uses Monday.com | Monday.com | Strongest of these three options |
| Nothing is connected | A local file | Still works |

Monday.com earns its rating because board items act as records, per-column updates work, reading and writing are both supported, and the contact timeline already holds emails, calls, meetings and notes. For an owner who is in Monday.com daily, the skill says maintaining their boards beats building a sheet they will forget to open.

Claude asks about the location once and then stops asking.

## Decision 2: suggesting an upgrade

An upgrade to a real CRM such as HubSpot is raised only when the data says so. The skill lists these signals:

- more than about 150 open deals
- more than one person needing to edit at the same time
- the owner asking for reporting the sheet cannot do

The suggestion is made a single time. According to the skill, an owner who has decided against a CRM has usually decided for a reason, and nagging turns a useful skill into an annoying one.